`ant auth login --scope "org:admin"` replaces the OAuth scopes that Anthropic's `ant` CLI normally requests and asks for `org:admin` alone. That privileged scope serves the Claude API's organization-administration endpoints, and by itself it can't call Claude. The `--admin` flag (`ant` 1.39.0 or later) behaves differently: it adds `org:admin` to the scopes already being requested instead of substituting for them.